A team that wants to launch its own generative AI-enabled product with Claude can deploy by itself through the Claude Console and pay as it goes. All Claude models are accessible, tiers are based on usage, and rate limits increase automatically. Prompting guides and developer docs come with it. Anthropic presents this set as the "Build on your own" option of Claude Platform.